An agency developer has a clear requirement from a client: the homepage must score at least 90 in Lighthouse. She keeps prompting Claude Code, measuring the page, and prompting again, deciding each time whether the work is finished.

In the summary of the Claude Code article "Loop engineering: Getting started with loops," her case is a goal-based loop. It suits times when you know what done looks like. What you hand off is the stop condition, and the tool to reach for is `/goal`:

```
/goal get the homepage Lighthouse score to 90 or above, stop after 5 tries.
```

Each time Claude tries to stop, an evaluator model checks the condition and sends it back to work until the goal is met or the defined number of turns is reached. She no longer makes the finished-or-not decision after every attempt.